# How to set up custom subagents that Claude Code delegates to reliably

A custom subagent in Claude Code is a reusable specialist, such as a security reviewer or test writer, defined in a markdown file in `.claude/agents/` (project level) or `~/.claude/agents/` (user level). Claude delegates to it automatically when a task matches its description. These steps follow Anthropic's subagents guide of April 7, 2026.

1. **Write the description around the trigger.** Claude decides when to delegate by reading the description field, so it should state the conditions under which the agent applies and not only what the agent is good at. The guide's comparison is that "Reviews code for security issues before commits" routes better than "security expert." The first names a task and a moment, while the second names only a capability.

2. **Keep the roster short.** Defining a specialist for every conceivable job is tempting, but the guide warns that flooding Claude with options makes automatic delegation less reliable. It reports that most teams settle on a handful of well-scoped agents rather than a sprawling roster.

3. **Put standing rules in CLAUDE.md.** The agent files answer the question of who the specialists are. The question of when Claude should reach for them belongs in CLAUDE.md. A rule that every code review must pass through a read-only subagent, for instance, lives there. Since Claude reads that file as each conversation begins, the rule applies in every session and for every teammate, and nobody needs to remember to ask for it.